After moving his start script into a subfolder, Tomás found that his email assistant offered no one-click buttons, and a new hidden log folder had appeared in an unexpected place. His server follows the Actions Specification (v2) of the email-agent demo in the anthropics/claude-agent-sdk-demos repository.

The TypeScript `ActionsManager` class in that design resolves both of its folders relative to `process.cwd()`, the working directory of the process:

```typescript
private actionsDir = join(process.cwd(), "agent/custom_scripts/actions");
private logsDir = join(process.cwd(), "agent/custom_scripts/.logs/actions");
```

Action templates, the files that define each one-click operation, are read from the first path, and execution logs go to the second. The constructor calls `ensureLogsDir()`, which runs `mkdir(this.logsDir, { recursive: true })` if the logs directory doesn't exist. That explains the stray folder. Tomás needs to start the process from the directory that contains `agent/custom_scripts/actions`.